`feed_messages` in the Ruby SDK's beta tool runner for the Claude API has different consequences depending on where it is called. Inside an `each_message` or `each_streaming` block, it takes over message history: the runner does not append that turn's assistant message or tool results, and your code must keep the conversation valid. Reassigning `runner.params[:messages]` inside those blocks does the same. Between calls to `next_message`, the method only adds messages and does not take over:

```ruby
runner.next_message
runner.feed_messages({role: "user", content: "Also check Boston."})
runner.next_message
```